Word files packed in a ZIP archive, one per text tab, are what the Compliance API returns for the text of a Claude Doc (`artifact_type` `claude_docs`). Getting them from the Download Code Artifact Content endpoint requires the query parameter `multi_file_format` set to `zip`, since no other download form exists for a Doc. A request that omits the parameter fails with a `422` and the code `multi_file_unavailable`.

```bash
curl "https://api.anthropic.com/v1/compliance/apps/code/artifacts/$ARTIFACT_ID/content?multi_file_format=zip" \
    -H 'anthropic-version: 2026-10-21' \
    -H "Authorization: Bearer $ANTHROPIC_COMPLIANCE_API_KEY"
```